**Decision guide: does Oracle's Databricks Migrator plugin match your migration?**

Four questions help a team compare its project with what Oracle claims for Oracle AI Data Platform Workbench Databricks Migrator, a plugin in the Claude plugin marketplace on claude.com.

**Where is the work coming from, and where is it going?** The plugin is described for one route, which starts at Databricks and ends at Oracle AI Data Platform (AIDP).

**What needs to move?** According to Oracle's listing, the automated migrations handle notebooks, jobs, schedules and catalog DDL (data definition language, the statements that define catalog objects). A team can check its inventory against those four categories. The plugin is described as planning these migrations as well as executing them.

**Is a live AIDP cluster available?** The migration has two passes. The first rewrites dependencies. The second takes place on a live AIDP cluster, where the plugin executes, verifies and fixes cell by cell with Claude, a cell being one unit of a notebook. A team should therefore count a live cluster as part of its preparation for Pass 2.

**How does the team want to direct the work?** Oracle built the plugin so that users operate the AIDP Databricks Migration Toolkit through natural language. The toolkit is the thing being driven, and the plugin supplies the natural-language way of driving it.